**Git `source` in an HTTPS-hosted marketplace (Claude Desktop on 3P)**

A plugin's `source` in an HTTPS-hosted plugin marketplace isn't limited to a zip archive; it can point at a git repository too. Claude Desktop clones that repository without a credential, so the organization's perimeter firewall must allow the repository's host. Devices on versions before Claude Desktop 20.12914.0 also need Git installed. Automatic installation applies only when the `source` carries a full commit SHA in `sha`.